Kenji is prototyping a market-research agent for a consultancy. He wants it to run on hosted infrastructure with open access to the network, and he has no wish to set up a server of his own for the experiment.

Claude Managed Agents (beta) runs each session in an environment that is created first. For a cloud environment with unrestricted network access, the `config` sets `"type"` to `"anthropic_cloud"` and `"networking"` to `{"type": "unrestricted"}`. Using the Anthropic Python SDK:

```python
import anthropic

client = anthropic.Anthropic()
env = client.beta.environments.create(
    name="proposal-meridian",
    config={"type": "anthropic_cloud", "networking": {"type": "unrestricted"}},
)
```

Kenji can replace the `name` with one that describes his project. The returned `env.id` is what he later passes as `environment_id` to `client.beta.sessions.create`, together with the agent to run and `betas=["managed-agents-2026-04-01"]`.